**Q: Any way to see a remote host's Claude Code settings from inside Claude Desktop?**

There is. Claude Desktop v18.35363.2, released 2026-12-04, added a list of your saved SSH connections to the `settings.json` page in Settings, so that you can view a host's Claude Code settings.

The list isn't available in three cases:

- in third-party deployments, where Claude Desktop is deployed with a third-party provider
- where `allowedWorkspaceFolders` is set
- where a HIPAA restriction applies

Any one of these is enough to keep the list from being available. If your version is 18.35363.2 or later, you have saved SSH connections, and the `settings.json` page shows no list, those three conditions are the ones to check.